`PermissionDenied` is a Claude Code hook event that fires when auto mode denies a tool call, including denials that come without a classifier verdict. A hook on this event can return JSON with `hookSpecificOutput.retry: true` to tell the model that it may retry the denied tool call. The flag has a limit: when the classifier produced no verdict, Claude Code ignores `retry`.